For a Slack channel where each new top-level post from a workspace member should get a Claude session of its own, Claude Tag can start that session in a thread under the post. Not every message triggers one, so code shouldn't assume that each message has a session. In claude.ai the option reads **Start a thread session for every top-level message**, and in the Claude Tag API (beta, Claude Enterprise organizations only) it is the reply mode whose `type` is `thread`.